**Reading the result of `runDeviceChecks`: a guide**

`runDeviceChecks(videoCanvas)` is the async function at the center of the Diagnostic Page Pattern, a Zoom Probe SDK example in the probe-sdk skill of the Zoom plugin for Claude. It proceeds from permission to device enumeration, ID selection, an audio diagnosis and a video diagnosis, in that order. It has three return statements, and the shape of the returned object shows how far the run got.

**`ok: false` with `stage: "permission"`.** The very first call failed, so no devices were listed and no diagnosis ran. The `error` field holds the error from the permission request, which asks for audio and video together.

```javascript
const permission = await prober.requestMediaDevicePermission({ audio: true, video: true });
if (permission.error) return { ok: false, stage: "permission", error: permission.error };
```

**`ok: false` with `stage: "devices"`.** The permission request came back without an error, but listing the devices did not.

```javascript
const devices = await prober.requestMediaDevices();
if (devices.error) return { ok: false, stage: "devices", error: devices.error };
```

**`ok: true`.** The function reached its last line and returned `{ ok: true, devices: devices.devices, audioResult, videoResult }`. The two diagnosis results are passed along without an `error` check inside the function.

To work out which hardware a completed run used, look at the returned `devices` list. The function takes the first entry of each relevant `kind`: `"videoinput"` for the camera, `"audioinput"` for the microphone and `"audiooutput"` for the speaker. A list with no camera or no microphone means that the ID `"default"` was used for that device. The speaker is treated differently, because the example gives its ID no fallback value.